At a logistics company, a nightly job compares the repositories Claude can reach from Slack with yesterday's snapshot. One morning it reports that `acme/tracker` vanished and `acme/shipment-tracker` appeared, although nobody edited any access.

A rename on GitHub explains this. In the Claude Tag API, a beta available only to Claude Enterprise organizations, Get Bundle Repositories returns a Claude Tag Bundle's write access and read-only repository lists. Entries in those lists use the names that GitHub has at the time of the request. An entry therefore changes when its repository is renamed, and also when its GitHub organization is renamed.

Before the job raises an alarm over a pair of removed and added names, it should consider whether the repository or the organization got a new name on GitHub since the last snapshot.